**How to collect organization analytics with the Anthropic Rust SDK**

Organization activity data in the Anthropic Rust SDK (anthropic-sdk-rust) sits under `client.organization().analytics()`. There are seven sub-resources: `summaries()`, `users()`, `apps().chat().projects()`, `connectors()`, `plugins()`, `skills()` and `artifacts()`. All seven expose `list` and nothing else, so every call is a `GET` beneath `/v1/organizations/analytics/` that returns a `Page` when awaited.

1. Begin with the single-day summaries. `summaries().list(SummaryListParams)` requests `/v1/organizations/analytics/summaries` and returns `Page<AnalyticsSingleDayActivitySummary>`.
2. Add activity by user with `users().list(UserListParams)`, which requests `/v1/organizations/analytics/users` and returns `Page<AnalyticsUserActivity>`.
3. For chat projects, follow the longer chain `apps().chat().projects().list(ProjectListParams)`. Its path mirrors the chain, `/v1/organizations/analytics/apps/chat/projects`, and the result is `Page<AnalyticsProjectActivity>`.
4. Fetch artifact activity with `artifacts().list(ArtifactListParams)`, which reads `/v1/organizations/analytics/artifacts` into `Page<AnalyticsArtifactActivity>`.
5. Finish with connectors, plugins and skills. `connectors().list(ConnectorListParams)` reads `/v1/organizations/analytics/connectors` into `Page<AnalyticsConnectorActivity>`, `plugins().list(PluginListParams)` reads `/v1/organizations/analytics/plugins` into `Page<AnalyticsPluginActivity>`, and `skills().list(SkillListParams)` reads `/v1/organizations/analytics/skills` into `Page<AnalyticsSkillActivity>`.

In this code, `client` and the two params values are already built:

```rust
// summary_params: SummaryListParams
// listed type: Page<AnalyticsSingleDayActivitySummary>
let summaries = client
    .organization()
    .analytics()
    .summaries()
    .list(summary_params)
    .await;

// project_params: ProjectListParams
// listed type: Page<AnalyticsProjectActivity>
let projects = client
    .organization()
    .analytics()
    .apps()
    .chat()
    .projects()
    .list(project_params)
    .await;
```

Projects are the one sub-resource that needs the intermediate `apps()` and `chat()` calls. The other six hang directly off `analytics()`.